**Do I have to pick between zero data retention and HIPAA when I add the Claude memory tool, or does it qualify for both at once?**

It qualifies for both, so there is no choice to make. The memory tool, which lets Claude keep files that persist from one conversation to the next, is listed as eligible under zero data retention (ZDR) and as eligible under HIPAA. An application that must satisfy the two requirements together can use it. The statuses differ in one respect: ZDR eligibility carries restrictions that apply to Covered Models, while the HIPAA entry reads simply Eligible. Both statuses describe calls to `/v1/messages` that include the `memory` tool.